Continuous policy enforcement with automated compliance checking is the Advanced-tier AI governance capability in Anthropic's guide "Zero Trust for AI agents." The Advanced tier is aspirational for most organizations and the baseline for those with high-risk deployments or stringent regulatory requirements. This capability integrates policy checks into deployment pipelines, implements automated detection of policy violations, establishes metrics for policy compliance and effectiveness, maintains audit trails of governance decisions, and updates policies based on incident learnings.